**Q: I'm new to legal tech. When someone sends Wordsmith a pile of contracts by email, what does the platform actually do with it?**

Anthropic's case study of Wordsmith describes a workflow for email bundles that contain hundreds of pages of contracting data. Wordsmith's Claude-powered platform deconstructs the agreements, analyzes them against 300-point playbooks (the compliance checks applied to the contracts), scrapes linked documents, and produces fully marked-up Word documents. The case study puts the accuracy at "high-90%." Wordsmith CEO Ross McNairn compared the result with manual work: "This does what would have taken 3 or 4 days from a paralegal."